To bring Zoom Contact Center into an Android or iOS app, the partner-built Zoom plugin for Claude points to SDK service lifecycle patterns; this is its native mobile surface. To put Contact Center on a web page, it calls for campaign/web SDK scripts combined with readiness gating, which is the website embed surface. Both recommendations come from the plugin's Contact Center Integration guide.